**I tried Claude's Message Batches API in early December 2024 and dropped it. What improved in the weeks right after?**

Two updates landed around the turn of the year, beyond the removal of the beta header requirement on December 17, 2024. On December 19, 2024, the Message Batches API gained a delete endpoint. Then on January 10, 2025, Anthropic optimized its support for prompt caching to improve the cache hit rate.

Prompt caching reuses prompt content across requests, and the hit rate reflects how often a request finds its content already cached. The January change was an improvement to that rate, not a promise that every request in a batch would hit the cache, so measure it on your own workload.